Tomasz, an IT administrator, is asked to let Claude read monitoring data while his colleagues troubleshoot in their channels. He assumes that he has two choices: find a Datadog MCP server to run, or ask a teammate to share the connector from their own claude.ai account.

Neither describes the Datadog connector in Claude Tag. It isn't an MCP server, and it isn't a member's personal claude.ai connector. It calls Datadog's HTTP API, using a credential that belongs to Claude.

What Tomasz needs is an API key and an Application key from a Datadog service account. He enters them under **Organization settings > Claude Tag > Claude's connectors**, in the Datadog entry for his account's site. He also pairs the connector with the Datadog plugin from Anthropic's plugin marketplace, so that Claude knows how to call the API.